Every Monday, a facilities team at an office park reads a digest of reported building faults, produced by a Ruby job that uses Claude. The job's maintainer wants one trace that shows his own step, the client library's work and the Claude API's part as a hierarchy.

OpenTelemetry tracing in the Anthropic Ruby SDK produces that hierarchy when the SDK is called from inside one of the application's spans, the recorded operations that make up a trace. Here `tracer` is the job's own OpenTelemetry tracer:

```ruby
tracer.in_span("summarize_issues") do
  # ... send the session event ...
end
```

Three levels result:

1. The application's `summarize_issues` span is outermost.
2. The SDK span sits inside it.
3. The API span sits inside the SDK span.

The tracer provider must be registered before the first call that should be traced.